A team that wants its prompts cached on Claude Platform needs to know the name to put in its code, how long caches last and how caching benefits pricing. The name is `cache_control`, and the feature is called prompt caching. Cache durations, pricing benefits, usage details and implementation examples for the Claude API all appear on the page `https://platform.claude.com/docs/en/build-with-claude/prompt-caching.md`.